**Toolset-wide settings and per-tool switches**

Tool access for an agent in Claude Managed Agents (beta) is set at two levels: a baseline for the whole toolset, and individual switches for named tools. Turning the baseline off and flipping chosen tools on yields an allowlist. The baseline, which also carries the permission policy, is `default_config`; the switches are the entries of `configs`; both are keys of `agent_toolset_20260401`. This Python SDK value permits web access and nothing else:

```python
{"type": "agent_toolset_20260401",
 "default_config": {"enabled": False, "permission_policy": {"type": "auto"}},
 "configs": [{"name": "web_search", "enabled": True},
             {"name": "web_fetch", "enabled": True}]}
```